**Q: I assume the Linear bridge in claude-quickstarts needs Postgres or at least some lookup table, so it can remember which Claude session belongs to which Linear conversation. What do I have to provision?**

You don't need to provision either one. The bridge in the Linear × Claude Managed Agents quickstart (`managed-agents/linear` in anthropics/claude-quickstarts) is stateless, with no database and no mapping table. Its only routing state is the `metadata` on the Managed Agents session itself, which carries two keys: `linear_session_id` and `linear_org_id`. The bridge attaches that metadata when it creates the session. When the session goes idle, the bridge retrieves the session and reads the same metadata back to route the reply to Linear.